At a veterinary clinic, the practice manager reviews the monthly spend for a reference assistant that staff use between appointments. It runs on `claude-sonnet-5-6` through the Claude API, and a handful of requests were declined. She asks the developer for a simple rule on which of those cost money.

The rule takes two questions. First, when did the refusal (the declined request) arrive? One that comes partway through the response is billed in any category. Only if it came before any output does the second question apply: what does `stop_details.category` say? That field names the refusal's category, and some categories are billed before output while others are not.

The developer checks timing first and category second. He keeps the billed categories in a list that is easy to edit, because that set can change.